**Which outside service does Bulk Photo & Video Upload for Etsy connect to?**

It connects to `mcp.makebox.ai`. The plugin's page in the Claude marketplace has a "What's included" list, and the first item there is a connector named Makebox, meaning a link from the plugin to an outside service. Its entry reads "Connects to mcp.makebox.ai".

Makebox is the one connector shown for Bulk Photo & Video Upload for Etsy. The remaining items in the list are the plugin's skills for working with Etsy listing photos and videos, such as `bulk-upload-photos` and `add-listing-videos`.